Four values are documented for `purview_sensitivity_labels.type` in the Compliance API: `found`, `unreadable`, `not_applicable`, and `not_checked`. The field reports whether Anthropic read an uploaded file's Microsoft Purview sensitivity labels, a beta feature for Claude Enterprise. Any other value should be handled as `not_checked`. This Python function does so, and it returns `None` when the object is absent or `null`, meaning no answer was recorded:

```python
KNOWN = {"found", "unreadable", "not_applicable", "not_checked"}

def label_status(entry):
    result = entry.get("purview_sensitivity_labels")
    if result is None:
        return None
    return result["type"] if result["type"] in KNOWN else "not_checked"
```